**Decision guide: what happens to a Claude usage credit balance when your account changes**

Usage credits are bought by Pro, Max, and Ultra subscribers to continue using Claude past their included limits. Before changing an account that holds a balance, find your case below.

**You plan to cancel the subscription.** No refund is issued. The balance stays on the account, but it can be used only with an active paid plan.

**You plan to delete the account.** No refund is issued, and the remaining credits are forfeited. Use the balance first.

**You are upgrading to Team in place.** Credits bought directly from Anthropic are refunded.

**You are moving a personal account to an organization**, for example with Bring what you can, **or closing it with Start fresh.** Credits bought directly from Anthropic are refunded here too.

**The account closes at a domain claim deadline.** The same refund of directly purchased credits applies.

**You want money back for credits already spent.** Used credits are never refunded.

Outside the refund cases above, treat a purchase as non-refundable. Exceptions apply where local law requires them or in cases of fraud.

**You intend to leave the balance untouched for a long time.** Check the purchase date. Credits bought before December 7, 2026 don't expire. Those bought on or after that date generally expire 12 months after purchase, whether they came from a one-time purchase, a usage bundle, or auto-reload, and whatever is unused is removed from the balance at that point. Certain countries may have different expiration dates, which the Consumer Credit Terms describe.